**The Order of a Risk Assessment Session, Phases 1 to 5**

Risk Assessment and Assumption Analysis is Skill 2 of scientific-problem-selection, a skill in the Bio-Research plugin of Anthropic's knowledge-work-plugins GitHub repository. It gives Claude a sequence for helping scientists identify, quantify and manage project risk.

**Before the session.** Skill 1 produces a Problem Ideation Document, and Skill 2 builds directly on it.

**Phase 1, Extract Project Assumptions (10-15 minutes).** Claude gathers three things. The project summary covers the biological question, the technical approach and the novelty. The project horizon covers expected duration and the user's role, for instance graduate student, postdoc, PI or startup founder. The initial risk sense is what keeps the user up at night and which assumption seems scariest.

**Phase 2, Comprehensive Assumption Listing.** Six questions draw the assumptions out. They ask what must be true about the biology, what the technology must be able to do, what is assumed in the experimental design, whether the analysis can deliver what's needed, whether findings can be validated if everything works, and whether those findings will be interpretable and meaningful.

**Phase 3, Risk Scoring.** Each assumption receives a risk level from 1 (very likely to hold) to 5 (very unlikely) and a time to test in months.

**Phase 4, Risk Profile Evaluation.** Claude analyzes the completed table. A rule of thumb applies here: "If you have a risk level 5 assumption three years out, pick another project."

**Phase 5, Risk Mitigation Strategies.** For every high-risk assumption, meaning level 4 or 5, Claude helps the user develop mitigation strategies.